A fourth-year student has been stuck for months and suspects he locked in too many decisions early. The Unfixing Exercise, Phase 8 of the Parameter Fixation Strategy reference in Anthropic's bio-research plugin, is meant for escaping such a rut. He first describes the project's current state, then releases one choice at a time:

1. Unfix the system, keeping question and tool. What other systems could he study, and which would be easier, faster or more informative?
2. Unfix the tool, keeping system and question. What other methods exist, and which are more mature, accessible or powerful?
3. Unfix the question, keeping system and tool. What else could he ask, and which would be more impactful or feasible?

Here the system is the organism, cell type, tissue or molecule. If any unfixed version seems better than his original, the reference concludes that he over-constrained the project.